**Q: I keep seeing "Claude Platform on AWS" as an option for Claude Code. Is that a copy of Claude that AWS runs, with new models showing up later?**

No. Claude Platform on AWS is the Claude API operated by Anthropic, combined with three things from AWS: authentication, IAM access control, and billing through AWS Marketplace. Requests go directly to Anthropic's API, so the models and API features you can use are the same ones the Claude API offers, on the same release schedule. It suits a team that wants AWS to handle identity, permissions and invoicing while Anthropic serves the requests. The parity covers the API itself. Claude Code has some features of its own that are unavailable or work differently on this provider.